`client.files.upload(...)` lets one outcome rubric serve many Claude Managed Agents (beta) sessions. A rubric is the Markdown list of criteria that a grader scores work against. Upload it a single time, keep the returned file's ID, and reference that ID in every session's `user.define_outcome` event. In Python, with `rubric` as the uploaded file:

```python
{
    "type": "user.define_outcome",
    "description": "Build a DCF model for Costco in .xlsx",
    "rubric": {"type": "file", "file_id": rubric.id},
}
```

This file form replaces the inline `{"type": "text", "content": ...}` form.